If an agent built on Claude Fable 5.2 spends more tokens than expected, calls tools more often than wanted, or keeps users waiting on each turn, the prompt is only part of the picture. How much the model thinks is adjustable too, and a single setting drives all of these quantities. That setting is effort, which runs from `low` through `medium`, `high`, and `xhigh` up to `max`. Adjust it alongside prompt changes.